A vendor sells an enterprise assistant platform built on the Claude API. A product manager wants to pass one of Anthropic's safeguards offerings along to the businesses on the platform and asks the developer what the vendor has to agree to.

The offering is Enterprise Frontier Safeguards (EFS), and it has its own terms. An organization that accepts the EFS terms can offer EFS to its end customers, meaning the customers who use Claude through its product or platform. For this vendor, the end customers are the businesses using the assistant.

The developer's answer is that the vendor accepts the EFS terms, and the guide "Offer Enterprise Frontier Safeguards to your customers" covers this case. It is one of the paths that Anthropic lists for user profiles, the feature that lets Anthropic tell each end customer's API traffic apart.